Seven Excel tabs, with running and historical checks each split into a token version and a fiat version, identify the TRES Finance Ledger Reconciliation report. The running pair is Running Token Reconciliation and Running Fiat Reconciliation, and the historical pair is Historical Token Reconciliation and Historical Fiat Reconciliation. Summary, Inventory Reconciliation and Roll Forward Reconciliation make up the other three. The tres-report-advisor skill of the TRES Finance plugin for Claude Code records this layout under API type `RECONCILIATION_LEDGER`.